**Q: I'm filtering Managed Agents session events with `created_at[gte]`. That compares against when the event was created, right?**

The name suggests so, but the comparison uses the event's `processed_at` value. This holds for all four time filters on the beta List Events endpoint of the Claude API, `GET /v1/sessions/{session_id}/events`:

- `created_at[gt]`: after the time, exclusive
- `created_at[gte]`: at or after the time, inclusive
- `created_at[lt]`: before the time, exclusive
- `created_at[lte]`: at or before the time, inclusive

Each is an optional query parameter holding a date-time string. An event whose `processed_at` equals your boundary exactly is returned by `gte` or `lte` and excluded by `gt` or `lt`.

```
GET /v1/sessions/{session_id}/events?created_at[gte]=2026-01-01T00:00:00Z
```